`projectsEnabled` and `disabledBuiltinTools` both affect project chats in Claude Desktop on third-party (3P), the conversations where Claude starts a thread for each piece of a project's work. Setting `projectsEnabled` to `false` hides Projects, and project chats then take no messages. Where `disabledBuiltinTools` lists the following tool name, projects have no project chat at all:

```json
[
  "mcp__session_info__read_transcript"
]
```